# Design note: account records for an app that uses Sign in with Claude

**Context.** Our app is adding Sign in with Claude, the beta feature through which people register and log in with a Claude account. Claude serves as the OpenID Connect provider. For each person it gives us an ID that is unique to our app, and we may request a name and an email address. We get no view of their Claude data, plan, or billing, so our user record has no fields for those.

**Decision 1: matching and merging.** The rules for linking a Claude sign-in to an existing account are ours to write. Our rule is that an email address counts as verified only when Claude marks it as verified. Where that mark is missing, a matching address alone will not cause two accounts to be merged.

**Decision 2: recovery.** Someone who signs up with Claude never sets a password with us. A recovery flow that assumes an existing password does not fit these people, so we will give them their own way to recover the account, and it ships together with the sign-in button.

**Decision 3: unlinking and deletion.** A person may unlink our app or delete their Claude account altogether. We can't depend on Anthropic to notify us of either event. No part of our account handling will wait for such a message, and an account in our database will not be taken as proof that the link to Claude still exists.